**Can I tell my manager that nothing leaves the sandbox now?**

*We run self-hosted Claude Managed Agents on Kubernetes, and I've been asked to confirm that cutting internet access ends all data leakage. True?*

Don't promise that. Setting `egress.mode: closed` in `cma-values.yaml`, the values file of the sandbox Helm chart, is the right way to block internet access: sandboxes then reach only your servers and the dispatcher. Data can still get out, though. One example is sandbox code that brings its own key or token for your server and uses it to store data there. The documentation in your release's archive describes the mode's other limits, and you should review them before agents do real work.